A man who sells home beer-brewing kits wants his ads to show up beside what Quora readers are looking at right now. He is unsure whether to aim at particular questions, broader subjects or specific words, and he keeps confusing these with options based on what a person has read in the past. The `quora-ads-contextual-targeting` skill addresses both difficulties. It is part of the Quora Ads Optimizer plugin that Automations.app makes for Claude. The skill helps choose among three Quora options: Question Targeting, Topic Targeting and Keyword Targeting. It also separates contextual reach from interest and history. The first function speaks to his choice among questions, subjects and words, and the second to the distinction he has been mixing up.